**Q: The catalog in the new Foundry portal shows just one card for the Claude model I want, even though it supposedly has two hosting options. Is the second listing missing? And does Default settings let me choose?**

Nothing is missing. In the new Microsoft Foundry portal, every Claude model appears once in the catalog, however many hosting options it supports. Select **Discover** in the upper-right navigation, then **Models** in the left pane, and open the model's card. Select **Deploy**, then **Custom settings** to reach the deployment settings pane, where you can pick the hosting option. **Default settings** makes the choice for you: for a model available both Hosted on Azure and Hosted on Anthropic, it automatically configures the deployment as Hosted on Azure.